**`~/.claude/projects/` and Code session transcripts**

`~/.claude/projects/` stores the transcripts of Code sessions from Claude Desktop on third-party (3P). A full reset of the device's 3P state leaves these transcripts in place, so they have to be removed separately. The folder is shared: Claude Code in the terminal and standard Claude Desktop write to it too, and deleting it removes their transcripts along with the 3P ones.